After marking a long rulebook as reusable, the developer of a board game rules assistant isn't sure that anything changed. His workaround is a stopwatch: he times each Java call and guesses that the faster ones reused the stored text.

The Claude API reports prompt caching activity in the response itself, so timing is unnecessary. In the Claude Java SDK, cache hits are verified through two accessors on the response's usage object: `response.usage().cacheCreationInputTokens()` for input tokens that went into creating a cache entry, and `response.usage().cacheReadInputTokens()` for input tokens read from the cache.

```java
Message response = client.messages().create(params);
System.out.println("created: " + response.usage().cacheCreationInputTokens());
System.out.println("read: " + response.usage().cacheReadInputTokens());
```

He can send the rulebook request twice, log both values each time, and look at the read figure on the second call to see whether it hit the cache.